**Do my local allow rules need the trust step?**

*Allow rules in Claude Code's local settings file: do they wait until I trust the folder?*

No, provided git isn't tracking the file. Workspace trust is the step in which you trust a folder, and Claude Code requires it before applying `allow` rules from the committed `.claude/settings.json`. An untracked `.claude/settings.local.json` belongs to you rather than to the repository, so Claude Code applies its `allow` rules without that step.

The exemption ends once the file is tracked. If `.claude/settings.local.json` is tracked by git, the trust step covers it as well. When local `allow` rules appear to be waiting on trust, check whether the file is tracked in the repository.